**Q: Which ID goes first in the Python SDK's workspace member methods for the Claude Admin API? I keep mixing up user and workspace.**

It depends on the method. `add` and `list` lead with the workspace ID. `update` and `remove` lead with the user ID and receive the workspace through the `workspace_id` keyword:

```python
client = anthropic.Anthropic()

member = client.organization.workspaces.members.update(
    "user_01WxYzAbCdEfGhJkMnPqRsTu",
    workspace_id="wrkspc_01JwQvzr7rXLA5AGx3HKfFUJ",
    workspace_role="workspace_admin",
)

removed_member = client.organization.workspaces.members.remove(
    "user_01WxYzAbCdEfGhJkMnPqRsTu", workspace_id="wrkspc_01JwQvzr7rXLA5AGx3HKfFUJ"
)
```

The ID prefixes make a swap easy to spot: `user_` belongs in the positional slot for these two methods, and `wrkspc_` follows `workspace_id=`. For a Claude Console organization, make these member changes with an `org:admin` access token in `ANTHROPIC_AUTH_TOKEN` and with `ANTHROPIC_API_KEY` unset, as the SDK sends the key when both variables exist.